**Questions and answers: how the ncr-writeup skill handles gaps in the evidence**

These answers describe the `ncr-writeup` skill in the Claude for Manufacturing plugin, which writes nonconformance reports (NCRs).

*Will it supply a plausible requirement when none turns up?*
No. When the violated requirement genuinely cannot be found, the NCR is flagged as blocking and the skill lists what it searched. Inventing a requirement is ruled out.

*What if two revisions of the print are in use?*
Both go into the record, along with a statement of which one the part was built to. The skill's instructions say this is often the finding itself and not merely a nuisance.

*How does a missing lot number affect the suspect quantity?*
The quantity grows. With incomplete traceability and no lot recorded, the skill widens the suspect scope and says why it had to.

*Why does a stale inspection export earn a warning at the top?*
The skill's stated reason is that "a containment scope computed from data that stops before the event is wrong in the dangerous direction." The same warning applies when the export does not cover the run.

*Can it call a defect new if it could not search past records?*
It cannot. Without the quality document library it records `no_searchable_history`, and the nonconformance is never presented as a first occurrence.

*Does a missing template stop the report?*
The report is still written. Lacking the plant's or the customer's template, the skill uses a neutral structure that covers its four questions (what was found, against which requirement, how many parts, and where they physically are) and flags that the controlled template was not available.